**Ending a Zoom RTMS stream from the backend**

When an app has finished processing, its Zoom RTMS stream can remain open until an external stop event shows up. The backend can end it directly instead. Following the RTMS troubleshooting guide in the partner-built Zoom plugin (Anthropic's knowledge-work-plugins repository), it writes a control message to the signaling WebSocket, takes the `STREAM_CLOSE_RESP` reply as the acknowledgement, and then moves on to local cleanup:

```javascript
signalingWs.send(JSON.stringify({
  msg_type: 21, // STREAM_CLOSE_REQ
  rtms_stream_id: streamId
}));
```

Message type 21, carrying `rtms_stream_id`, is named `STREAM_CLOSE_REQ`.